One key can be enough for a Claude Enterprise script that reads member costs and then checks limits. The primary owner picks scopes when creating the Admin API key, so that is the moment to include everything the script calls. Such a script first pulls spend over a date range, grouped by member, to decide whom to examine, and then reads each person's limit from `GET /v1/organizations/spend_limits/effective`, which needs `read:spend_limits`. The first step uses the cost endpoint of the Usage and Cost Analytics API, and it adds one more required scope: `read:analytics`.